**A lookup table for Claude citation types**

Each citation from the Claude Messages API declares a `type`, and that value identifies both the kind of document cited and the two fields that locate the passage.

| `type` | Document | Location fields |
| --- | --- | --- |
| `char_location` | Plain text | `start_char_index`, `end_char_index` |
| `page_location` | PDF | `start_page_number`, `end_page_number` |
| `content_block_location` | Custom content (a list of blocks that the developer supplies) | `start_block_index`, `end_block_index` |

One response is not limited to one row of this table. An answer that draws on all three kinds of document can contain all three types.